Every uptime report for a statistics homework checker shows almost no failed calls, while teachers forward screenshots of feedback that cuts off mid-sentence. The developer monitors only exceptions and non-200 responses.

One likely cause is a classifier refusal. When a Claude Platform safety check declines a request, the Messages API still returns HTTP 200, with no answer or part of one. Error rates don't include these responses, and error handlers and automatic retries don't catch them, so refusals need their own count. In Python:

```python
if response.stop_reason == "refusal":
    details = response.stop_details
    category = details.category if details else None
    print("refusal", category)
```

The `category` field can be `null`, so the counter must accept an empty value. On a refusal, the checker also discards any partial output and shows the explanation or its own message.